# Troubleshooting: an MCP client loses access after re-authorizing

**Applies to:** Model Context Protocol (MCP) clients on HTTP-based transports, MCP authorization version 2026-07-28.

**Symptom.** The MCP server challenges one operation, naming scopes in its `WWW-Authenticate` header. The client authorizes again and that operation succeeds, but operations that worked earlier now lack permission.

**Likely cause.** The new authorization request listed only the challenged scopes. This second round is the step-up authorization flow, and in it a client SHOULD ask for the challenged scopes together with any scopes granted before. Leaving out the earlier grants risks losing permissions that other operations need.

**Fix.** Keep track of the granted scopes and add the challenged ones to them. Do not trim the challenge while merging. Those scopes are required to satisfy the current request, and a client MUST treat them as authoritative for the current operation.

**A workaround to avoid.** Requesting every conceivable scope at first sign-in, so that step-up never happens, runs against the specification. MCP clients SHOULD follow the principle of least privilege and request only the scopes necessary for their intended operations.

**Why step-up occurs at all.** A later challenge is part of the design. The `scopes_supported` field in the server's Protected Resource Metadata document is intended to list just the minimal scopes for basic functionality. Additional scopes are requested incrementally through step-up, so a client that began with `scopes_supported` should be built to handle a challenge for more.